`pip install -U "anthropic[vertex]"` prepares a Python environment for Claude Models on Google Cloud (Google managed), Google's Claude offering on Agent Platform. TypeScript and C# each have a single install command of their own, for the packages `@anthropic-ai/vertex-sdk` and `Anthropic.Vertex` respectively.

```bash
# Python
pip install -U "anthropic[vertex]"
# TypeScript
npm install @anthropic-ai/vertex-sdk
# C#
dotnet add package Anthropic.Vertex
```